**When is it safe to resize a screenshot or cut down a long tool result: before the call, or any time later?**

Before you first send it. On Claude models with preserved thinking, code that clears, shortens, or re-encodes something already sent makes the thinking after it invalid, and the request can then get a 400 error from the prefix check. Do the trimming and downscaling when the result is produced, and resend that exact version afterward.

For cleanup later in the conversation, use the Claude API's context editing feature. Send `context_management` with an edit of type `clear_tool_uses_20250919`, along with the beta header `context-management-2025-06-27`. It clears old tool results, including any images inside them.